Loading completion and keeping it are separate steps for PowerShell users of the Claude API's CLI. Piping the generated script through `Out-String` and `Invoke-Expression` loads it:

```powershell
ant '@completion' pwsh | Out-String | Invoke-Expression
```

Persistence across sessions comes from appending it to `$PROFILE`:

```powershell
ant '@completion' pwsh >> $PROFILE
```

Each command asks the `ant` CLI for the `pwsh` script and writes the argument in single quotes, as `'@completion'`.